Deploying a Claude Enterprise MCP tunnel with only a server certificate means that its later certificate authority (CA) change follows the procedure for replacing that certificate's CA. Helm marks this case with `serverCertSecret`, the Docker Compose `setup` service carries no flag for it, and every `kubectl apply` or Kustomize install belongs here, using the Helm steps. Supplying a CA and its key (`caSecret`, or `--ca-dir` on Compose) calls for replacing your own CA. Supplying no certificate at all, shown by neither Helm value or by `--register-ca`, calls for replacing the CA that setup created.